A car-sharing startup's monitoring dashboard groups outgoing calls by URL path, and hovering over a path shows a short note about it. The developer adding notes for the fleet-report agent needs to know which paths share the same data-handling wording.

Three paths do. The agent runs on Claude Managed Agents (beta), whose data-handling status applies to these endpoints:

- `/v1/agents`
- `/v1/sessions`
- `/v1/environments`

One note can serve all three. It should say that Managed Agents is not eligible for zero data retention (ZDR), except for self-hosted Managed Agents under Legacy ZDR, and that it is not eligible for HIPAA, a status covering every Managed Agents sub-feature. Attaching the note only to `/v1/sessions` would miss the other two. The developer can add that sessions are stateful resources whose transcripts persist until someone deletes them.